Gareth runs a data pipeline team and once found a dead command and a wrong folder name in the notes written for Claude. He asks what gets checked before a new entry is considered finished.

The claude-md-improver skill, part of Anthropic's CLAUDE.md Management plugin, ends its update guidelines with a validation checklist. Before finalizing an update to a CLAUDE.md file, it has Claude verify six points:

- [ ] Each addition is project-specific
- [ ] No generic advice or obvious info
- [ ] Commands are tested and work
- [ ] File paths are accurate
- [ ] Would a new Claude session find this helpful?
- [ ] Is this the most concise way to express the info?

The third and fourth items address the errors Gareth found. The others apply the guidelines' principle that every line must earn its place in the context window.